**Why a model that works on one platform may be unlisted on another**

Model support for the beta browser and computer use SDK toolsets (Python and TypeScript, Messages API) is set per platform. Claude Sonnet 5.6, for instance, is missing on Amazon Bedrock, and Claude Mythos models are missing on Claude Platform on AWS. Comparing those two lists with the Claude API, both Google Cloud offerings and both Microsoft Foundry hostings leaves an overlap of six: Claude Haiku 5.5, Claude Sonnet 5, Claude Sonnet 5.5, Claude Opus 4.8, Claude Opus 5 and Claude Opus 5.5.